# Reaching the bottom of the digest and deciding what to do

A solo attorney advising several fintech clients finishes reading a regulatory update and asks herself what the sensible next move is. She does not want the tool making that call for her.

The reg-feed-watcher skill, from the regulatory-legal plugin in Anthropic's claude-for-legal repository, tells Claude to close with a next-steps decision tree as defined in the `## Outputs` section of the plugin's CLAUDE.md. Five default branches exist: draft the X, escalate, get more facts, watch and wait, and something else. The skill calls these "a starting point, not a lock-in", and has Claude customize the options to what the feed check just produced.

The choice stays with her. In the skill's words: "The tree is the output; the lawyer picks."